**Q: So if I want my second numbered list in `docx` to restart at 1, I give it a new reference name? And how should bullets be done?**

That's right. According to the `docx-js.md` tutorial in the resume-generator demo of anthropics/claude-agent-sdk-demos, each numbering `reference` (the name of a list definition) is an independent list. The same reference continues numbering (1,2,3 then 4,5,6), and a different one restarts at 1, so each separate numbered section needs a unique name.

Bullets must also come from the numbering configuration, never from unicode symbols in the text. Use the `LevelFormat.BULLET` constant, not the string "bullet", and include `text: "•"`:

```javascript
numbering: {
  config: [
    { reference: "bullet-list",
      levels: [{ level: 0, format: LevelFormat.BULLET, text: "•", alignment: AlignmentType.LEFT,
        style: { paragraph: { indent: { left: 720, hanging: 360 } } } }] }
  ]
}

new Paragraph({ numbering: { reference: "bullet-list", level: 0 },
  children: [new TextRun("First bullet point")] })
```